**An empty catalog is not a verdict**

An IT administrator, Grace, connects a vendor's Model Context Protocol (MCP) server to the company's agent platform. The dashboard says "This server has no skills" and disables skill loading, yet the vendor insists that it generates a troubleshooting guide per device model on demand.

The dashboard's logic is at fault. In the MCP Skills Extension (SEP-2640, created 2026-04-23), skills are directories of workflow instructions with a `SKILL.md`, enumerated by `skills/list`. A server whose catalog is large, generated on demand or otherwise unenumerable MAY return an empty or partial listing. Hosts therefore MUST NOT treat such a listing as proof that the server has no skills.

Grace asks the platform team to keep loading by URI enabled: `resources/read` reads an unlisted skill, and `skills/get` returns its entry. SEP-2640 is a Final proposal kept as a historical record, and the current MCP specification is authoritative.